**With and without the beta: compaction and tool changes**

Two habits of agent harnesses are hard to make append-only on Claude models with preserved thinking, such as Claude Fable 5.2 and Claude Haiku 5.5, where a `thinking` block stays valid only while the system prompt, tools and messages before it are unchanged. Each habit has a beta that helps and fallbacks for when the beta is out of reach.

| Habit | With the beta | Without it |
|---|---|---|
| Keep-tail or background compaction (summarize old turns, replay newer ones) | `compact-2026-09-04`, on-demand compaction, gives an append-only form | Server-side compaction or context editing where the product can use them, or simple compaction |
| A tool keeps its name but changes, or a connector re-lists on reconnect | `inline-tools-2026-09-15` sends the changed definition by value | Freeze the text (recommended), or rename |

*Simple compaction* sends the summary plus the new turn and replays nothing older. Keeping the existing scheme and accepting the lost reasoning is also allowed.

*The tool gap* exists because `tool_addition` under `mid-conversation-tool-changes-2026-07-01` is by reference, which leaves no natural way to append a new description for an existing name.

*Freezing* means replaying each tool's original text for the life of the conversation: stale, but valid, and the simpler option. *Renaming* is the strict append-only route: the revised tool is declared under a new name with `defer_loading: true`, `tool_addition` announces it, and `tool_removal` withdraws the old name.

Having the compaction beta does not end the evaluation. Run it through the eval as one more scheme and compare it with the unchanged harness run under `drop_block` (discard mismatched blocks), a setting that belongs in the eval runner's configuration and never in production code.